**When Claude Code ignores `ANTHROPIC_DEFAULT_MODEL`**

`ANTHROPIC_DEFAULT_MODEL` sets the starting model for new sessions in Claude Code v2.1.236 or later. It is ignored, and the Default option resolves as if you hadn't set it, in these cases:

- Its value is `default`, `inherit`, `opusplan` or `haiku`.
- `enforceAvailableModels` is on.
- Your organization's model restrictions exclude the model.
- The model isn't available to your account.

If the value is `opus` or `sonnet` and your organization excludes version 5.6 of that model, Claude Code can use the newest allowed version instead.